# Classmethod and Claude Code: A Timeline in Stages

This sequence follows Anthropic's customer story about Classmethod, a Japanese cloud integrator that adopted the coding tool Claude Code.

**Before adoption.** Available developer hours were falling further behind project requirements, which put at risk Classmethod's ability to satisfy client expectations while keeping code quality up. The company said its engineers "were unable to dedicate sufficient time to the tasks they should be focusing on."

**Evaluation and pilot.** Multiple AI agentic coding solutions were assessed. Claude Code was selected because, Classmethod said, "the quality of the generated code was significantly superior to that of other products." Anthropic reports that in an initial pilot the tool was exceptionally accurate and faithful to instructions, and that it produced practical code optimized for Classmethod's technology stack.

**In use.** Classmethod developed "rulesync," an open-source project for its development workflows, and Anthropic reports that Claude Code was used to implement 99% of its codebase. Code contributions shipped to production also rose. The count was 108 merged pull requests in January and 165 in May-June, an increase that let the team deliver features and fixes faster.

**Looking ahead, as of the story.** Classmethod intended to bring Claude Code to development-adjacent tasks such as library updates and detailed design generation, and to explore sub-agents functionality for greater automation. Its technical plans also included infrastructure integration for automatic Cloud Run Functions upgrades and improved UI implementation that adheres to design systems.